**When retrieved examples leave edge cases unresolved**

"This charge seems wrong" is a Billing Dispute, while "I have a question about my bill" is a Billing Inquiry. Separating them depends on intent and tone, which benefit from step-by-step analysis and can slip past a model that names a label immediately. The Claude Cookbook's "Classification with Claude" guide still had ambiguous cases after giving Claude Haiku 5.5 similar labeled tickets through retrieval-augmented generation (RAG). Its next step was to have the model reason aloud first and decide afterward, a method known as chain-of-thought prompting, abbreviated CoT.